Noor, a backend developer at a travel company, pulls her organization's claude.ai chat list and notices that no response ever holds more than 100 entries. Getting through the full history takes more requests than she would like.

The cap comes from the `limit` query parameter of `GET /v1/compliance/apps/chats`, the List chats endpoint among the Claude API's compliance endpoints. It sets the maximum number of results. The default is 100, the minimum is 1 and the maximum is 1000, so Noor can raise it:

```http
GET /v1/compliance/apps/chats?limit=1000
```

The value is a ceiling. A page can hold fewer than `limit` chats, even none, while the response's `has_more` field is true. Noor's loop therefore checks `has_more` and continues with `after_id` set to the latest `last_id`, without treating a short page as the end.